A developer running a customer-support agent for a bicycle shop keeps a nightly copy of the agent's notes, so that a bad edit can be traced and undone. The copies miss anything that changed twice in one day.

Claude Managed Agents (beta) already keeps this history. The notes live in a memory store, which is workspace-scoped memory that survives across sessions, and each text document in it is a memory. Every mutation of a memory is recorded as a memory version: an immutable snapshot whose ID starts with `memver_`. Because there is one snapshot per change and not one per night, both same-day edits appear. Memory versions are the surface meant for auditing changes and rolling them back. They are listed, newest first, with this request:

```
GET /v1/memory_stores/{memory_store_id}/memory_versions
```